To apply the same tool permissions, file access and MCP server configuration to every Claude Code user in an organization, an admin works from a single admin panel and does not need MDM (mobile device management). Anthropic calls this capability server managed settings. It also settles precedence between rule sources: a rule set by the admin as a managed rule takes priority over one that a developer adds.